Someone who wants to look for grant funding from within Claude can add a marketplace plugin made for grant discovery. Its tagline, as written on its listing, reads "Discover every grant opportunity in existence." The plugin behind that line is called Granted, and its page in the Claude marketplace is found at the address claude.com/marketplace/plugins/granted.